HackerOne is where Anthropic's security program is managed, according to the security policy (SECURITY.md) of the anthropics/anthropic-cli repository, which holds the `ant` command-line tool for the Claude Platform. The policy asks that any validated vulnerability in this functionality be reported through the HackerOne submission form, found at https://hackerone.com/4f1f16ba-10d3-4d09-9ecc-c721aad90f24/embedded_submissions/new.